A developer on a furniture retailer's returns team notices that the company's shared agent words a refund badly. He has write access to the agent's standing instructions and wonders whether he may just change them.

His company follows the `CONTRIBUTING-skills.md` template from Anthropic's single-agent-loop-kit, and under it he may not. The template gives the system prompt, which holds those standing instructions, to the central agent team and adds, "Nobody else edits it". That team owns two other things as well: the shared end-to-end eval, a scored test of the whole agent, and the review of new skills, tools and evals. Its job is end-to-end quality.

To get a change, he opens a request with the failing eval task that motivates it. Any skill or tool that his team builds also goes to the central team for review.